Can a repeated style guide be reused between calls instead of being treated as new each time? An editor-turned-developer asks this while building a copy-editing tool for a regional newspaper. Every article goes to Claude together with the same lengthy house rules, through Amazon Bedrock's `bedrock-runtime` endpoint (the `InvokeModel` and `Converse` APIs).

Prompt caching fits this pattern of repeated content, and `bedrock-runtime` supports it. The method matters, though. Automatic prompt caching, which is requested with a `cache_control` field at the top level of the request, is not supported on this endpoint. The developer has to use explicit cache breakpoints, marking in the request where caching applies. If a template brought over from elsewhere has a top-level `cache_control` field, it should be replaced with explicit breakpoints before being used on `bedrock-runtime`.